Choosing between the Messages API and Managed Agents on Amazon Bedrock changes which models offer control over token spending. Claude Mythos 5 has that control listed under the Messages API but not under Managed Agents. The reverse holds for Claude Sonnet 4.6, Claude Sonnet 5.6, Claude Opus 4.5, Claude Opus 4.6, Claude Opus 5.6, Claude Mythos 5.2 and Claude Fable 5.2, which appear for Managed Agents alone. The control is effort, and the separate Amazon Bedrock (bedrock-runtime) entry has a list of its own.